Running SQL across 135+ blockchain chains from within Claude is a capability claimed in a Claude marketplace listing. The same listing says the connector can look through its provider's schemas and documentation to find the right table. The figure of 135+ chains and the table-finding ability both belong to the Allium connector, whose schemas and docs are Allium's own.